Priya spent a long flight offline, and a teammate had just added a linting plugin to their team's marketplace, the catalog Claude Code installs plugins from. When she tried to install it, Claude Code answered `Plugin "<name>" not found in marketplace "<marketplace>"` with the hint `Your local copy may be out of date — try claude plugin marketplace update <marketplace>`.

That hint, or the alternative `The marketplace couldn't be refreshed (...)`, means Claude Code didn't refresh the marketplace before the lookup, which happens offline, for example. Her copy of the catalog may be stale. Once connected, she refreshes it by name in a Claude Code session:

```text
/plugin marketplace update <marketplace>
```

She then installs again. If the same message returns, the plugin name is the next thing to check: she opens `/plugin`, goes to **Discover**, and copies the name from the list.